**`batch_tool` may or may not be used**

Offering `batch_tool`, a meta-tool that bundles other tool calls, does not force Claude to use it. On the Claude API, Claude can wrap its calls in one `batch_tool` invocation or call the underlying tools directly in parallel; `claude-sonnet-5-5` did the latter in the Claude Cookbook's recorded run (March 5, 2025 recipe). Both deliver every call in one turn, so the client must handle either shape. In this Python helper, `process_tool_call` is your function that runs one ordinary tool by name.

```python
import json

def process_tool_with_maybe_batch(tool_name, tool_input):
    if tool_name == "batch_tool":
        results = []
        for invocation in tool_input["invocations"]:
            results.append(
                process_tool_call(invocation["name"], json.loads(invocation["arguments"]))
            )
        return "\n".join(results)
    else:
        return process_tool_call(tool_name, tool_input)
```